**Background processes, Git transfers and the egress gateway after a pause**

Three kinds of sandbox activity outlast a pause on a self-hosted Claude Managed Agents server. Background processes run until the session's container or pod ends, and they can survive the worker itself if it runs outside a container or pod. Git transfers through the server end within about 10 seconds. The egress gateway can send credentials for 1 minute and keep connections for 2 minutes. Stopping the sandbox is the action for all three, and it shortens the Git and gateway windows.